**Q: New to this. The approval email for Enterprise Frontier Safeguards arrived. Where do I click next on Claude Platform, and what will I be asked?**

Go to the Verification Portal at https://portal.anthropic.com, look under **Programs**, and open **Enterprise Frontier Safeguards** (the program is in beta). A setup button appears there. **Finish setup** is one example of its label, so click whichever setup button you're shown and follow the prompts.

Expect two questions about your organizations: how each one is used, meaning internal use or customer use, and whether it processes PHI (protected health information). Have those answers ready, because selecting **Customer use** can't be undone on your own. When you reach the terms, stop and either accept them or finish without them, depending on what your company decided.